**The developer's settings come before the customer's account**

Two of the reasons a link can be denied are the developer's to fix, so **Who can link** and **Test users** get inspected before anyone else is involved. If both are fine, the person hears that linking didn't complete and is asked which Claude account they used and what role they hold in the intended organization. A retry then goes through a new pushed authorization request. Claude Platform OAuth linked billing (beta) recommends this sequence for `access_denied`.